`Package.swift` gains Claude for Foundation Models, the beta Swift package that lets Apple's Foundation Models framework use Claude, through a single dependency entry. It names the GitHub repository and starts from version `0.1.0`:

```swift
dependencies: [
  .package(url: "https://github.com/anthropics/ClaudeForFoundationModels.git", from: "0.1.0")
]
```

Xcode offers an alternative to editing the manifest: choose **File** > **Add Package Dependencies…** and enter the repository URL.